**A colleague switched `region` under `secret_store`, and now our self-hosted Claude Managed Agents server can't find older vault credentials. How do we recover?**

Put the old `region` back. The `secret_store` section tells the server which secret manager holds the secrets of vault credentials, while the database keeps only a reference. After certain edits, the server no longer finds secrets that it wrote earlier, and it finds them again only when you restore the old values. The edits with this effect are:

- Removing the `secret_store` section
- Changing `type`, `prefix`, `region`, `project`, or `vault_url`
- Changing `mount` or `namespace`, two optional HashiCorp Vault settings
- Pointing `address` at another Vault

Choose these settings once, when you first configure the secret manager.